**Q: An MCP extension I was following now sits in `specification/archived/`. Does that mean it was abandoned?**

Not necessarily. Under SEP-3392 (Extension Lifecycle, created 2026-09-25), the `specification/archived/` directory of a Model Context Protocol `ext-<area>` repository holds two kinds of extension. Some have ended. Others have been promoted to Core, meaning that they became part of the core MCP specification through a Standards Track SEP. The directory alone therefore doesn't tell you which outcome applies, so find out whether the extension was promoted. If it was, its protocol changes now follow the rules of the core specification and are approved by the Core Maintainers.